**Our team has started tuning out metric alerts because there are so many of them. Does Anthropic's product-management plugin have any rules for keeping alerts useful?**

Its metrics-review skill gives four rules under the name "alert hygiene". First, every alert should be actionable: if nothing can be done about it, do not alert on it. Second, review and tune alerts regularly, because too many false positives lead people to ignore all alerts, which matches the problem you describe. Third, define an owner for each alert, so it is clear who responds when it fires. Fourth, set appropriate severity levels, since in the skill's words "Not everything is P0."